**Besides skills, does the Agentforce ADLC plugin come with agents of its own? What does each do?**

Four agents are included in the Agentforce ADLC plugin from the Claude marketplace, each with a distinct role in the Agent Development Life Cycle:

- `adlc-author` takes requirements and writes Agentforce Agent Script (`.agent`) files from them.
- `adlc-engineer` is the platform engineer, scaffolding Flow/Apex metadata and deploying agent bundles.
- `adlc-orchestrator` is a plan-mode orchestrator for the life cycle.
- `adlc-qa` tests Agentforce agents and optimizes them based on session trace analysis.

Deployment of agent bundles belongs to `adlc-engineer`, while trace-driven optimization belongs to `adlc-qa`.